**`org:admin` reaches further than usage data**

The `org:admin` scope covers the whole Admin API, of which usage reporting needs only a part. For that reason it should not be added to the operator service account of a Linked billing app (Claude Platform OAuth, beta), the account whose federation rule grants `workspace:developer` by default. When the app's back end needs figures from the Usage and Cost Analytics API, it authenticates with a separate Admin API credential, such as an Admin API key, and the operator account's scope stays as it is.